Two sellers on a craft marketplace posted the same wording. One listing went live and the other was refused, and the refused seller wants a reason. Tomás, who handles these complaints, is drafting requirements for a better review system.

The problem statement in Anthropic's "Content policy enforcement with Claude" cookbook gives him three. First, decisions must be consistent: two identical submissions can't get different answers. Second, rejections must be explainable, because submitters appeal and regulators ask. Third, whatever enforces the policy has to change safely, since the policy itself keeps changing. The cookbook's examples of such changes are a new state regulation and a new category of scam.

His complaint touches the first two constraints directly. The third arrives the next time someone edits the rules.